Lessons on extended thinking, image and PDF support, citations, and prompt caching with its rules are collected in one part of Claude Academy's "Claude with Amazon Bedrock" course. Right after the lesson on prompt caching rules comes a quiz listed at 3 minutes, the sixth of eight in the course. This part is the "Features of Claude" module.